A user of Anthropic's ai-governance-legal plugin (from the claude-for-legal GitHub repository) might say "new matter", "switch matter", "list matters" or "close matter". A substantive skill might need to find out which matter it is working in, or the practitioner might simply be working for several clients or on several matters. Each of these cases is a stated trigger for the same skill, matter-workspace, which keeps one client or engagement's context separate from the others.